**`conversation_id` in Anthropic SDK tracing**

`conversation_id` is an OpenTelemetry option of the Anthropic SDK that links several calls into one conversation. The SDK writes the ID you supply to `gen_ai.conversation.id`. By default the option has no value. Its name is `conversationId` in TypeScript, Java and PHP, `ConversationId` in C#, `option.WithOpenTelemetryConversationID()` in Go and `.conversation_id()` in Rust. A Python example value is `"conversation_id": "conv_42"` inside `open_telemetry`.